Chatbase started out as a document chat interface. It changed as enterprise customers pushed for more sophisticated features, and it became a platform that helps companies automate support across multiple channels while keeping their brand voice. Anthropic describes this evolution in its case study on Chatbase, which uses Claude for AI-driven customer service.